**Case signal and how a pilot measures it**

Signal, in an eval of a Claude-powered app, is how much a case can reveal from one improvement round to the next. A case that always passes or always fails reveals nothing. Signal is read from the pilot, the trial run made before the full eval, using three measures: score variance across repetitions of the case (cross-rep variance), distance from the median, and judge disagreement. Cases are ranked by signal, and the top K are kept.